**Permissions and secrets look right, but the cloud still rejects my Claude workflow**

*Experienced with Actions here. `id-token: write` is set and the secret names line up, yet Claude Code GitHub Actions still hits an authentication error with Google Cloud's Agent Platform. Anything on the cloud side?*

Inspect the trust configuration, meaning the cloud-side setup that tells your provider to accept the workflow's OpenID Connect (OIDC) token. It contains a repository condition, and that condition has to match your repository exactly. Compare it with the repository where the Claude Code GitHub Action runs. This is one of the three standard checks for authentication errors, alongside the two you've already done, and it applies equally to Amazon Bedrock and Microsoft Foundry setups.